Before the next sprint, an engineering manager named Tomás has to tell his team what must be ready so they can start embedding Zoom meetings in their desktop product. The Electron setup guide for the Zoom Meeting SDK, part of the Zoom plugin in Anthropic's knowledge-work-plugins repository, names three prerequisites.

The first is an Electron and Node toolchain compatible with the SDK package the team chooses, so compatibility is judged against that specific package. The second is a native build toolchain, which is needed for compiling Node addons. The third is a backend endpoint for signing the SDK's JWT (JSON Web Token). That last item means the work is not confined to the desktop client: Tomás needs server-side capacity in his plan, alongside developer machines that can compile native code.